**I want Claude Code to know our repo's layout, commands and conventions. Should I write all that into a custom output style?**

Put it in CLAUDE.md instead. In Claude Code, CLAUDE.md is the place for what Claude should know about your codebase: the project's conventions, its commands, and its structure. An output style does a different job, setting the role, tone, and format of Claude's responses for a session.

There is a practical reason for the split as well. CLAUDE.md remains loaded no matter which output style you pick. You can move from Concise to Explanatory, or to a custom style of your own, and the project knowledge in CLAUDE.md is still there, so you don't need to copy it into each style.